Cache-friendly design for Claude API prompt caching involves three practices: a frozen system prompt, a deterministic tool order, and deliberate placement of volatile content. Frozen means the system text stays the same between requests. Deterministic means tools are listed in the same sequence each time. Volatile content is whatever changes from call to call. All three matter because caching is a prefix match, where any changed byte invalidates everything after it.